On a Windows laptop, an accountant who automates reports with scripts runs a command in Command Prompt inside VS Code. It fails, and she asks Claude in the chat panel what went wrong. Claude can't see the command she just ran.

The Claude Code VS Code extension looks up terminal commands through VS Code's shell integration. That integration isn't available in Command Prompt, and it isn't available in Windows PowerShell under its default execution policy either. Switching between those two terminals wouldn't help her unless PowerShell's policy differs from the default.

For a terminal without shell integration, she can hand Claude the output herself by including it with `@terminal` in her message.